**How to have Claude write a tool schema for a Python function**

In Claude tool use, every tool function needs a JSON schema that describes its arguments. You do not have to write that schema from scratch, because Claude can generate it from the function itself. The steps below use a Python function named `get_current_datetime` and the Anthropic Python library.

1. Copy the tool function from your code.
2. Go to Claude, for example a new chat on Claude.ai, and paste the function into the message.
3. Include Anthropic's documentation on tool use as context, so that the schema can follow the best practices listed there.
4. Ask for the schema with a prompt along these lines: "Write a valid JSON schema spec for the purposes of tool calling for this function. Follow the best practices listed in the attached documentation."
5. Copy the generated schema into your code file.

Give the pasted schema a variable name that follows a consistent pattern such as `function_name_schema`. For `get_current_datetime`, the variable becomes `get_current_datetime_schema`, which keeps functions and their schemas organized.

As a last step, you can improve type checking by importing the `ToolParam` type from the Anthropic library and wrapping the dictionary in it:

```python
from anthropic.types import ToolParam

get_current_datetime_schema = ToolParam({
    # your schema dictionary here
})
```

This wrapper is not strictly necessary for the tool to function. Its benefit is that it prevents type errors when you use the schema later in your code.